**Q: Do I have to re-enter our plant details and rates every time I open a new chat with the Claude for Manufacturing plugin?**

No. The plugin's shared rules file, `shared/replies.md`, says the plant profile and the plant's rates are written once, by the `onboarding` skill. That is the skill that runs when you say "set us up" and asks about your systems, exports, shift pattern and vocabulary. Every later run finds the profile and rates with no folder, no project and nothing to upload. Claude for Manufacturing lives in the anthropics/claude-plugins-official repository on GitHub. Its README describes it as a reference implementation that is not actively maintained or monitored and is provided as is, without warranty.